Over several months, a payroll startup refined a request builder for its coding agent, which works through long database migration jobs. The builder controls how the model reasons, how much effort it spends, and how it selects tools. Before adopting Claude Opus 5.6, the team budgets a week to rewrite that module.

Those three groups of options need no rewrite. Claude Opus 5.6, which is built for long-running agentic coding and knowledge work, accepts the same thinking, effort, and tool choice settings as Claude Opus 5.5, so the existing values remain valid.

Accepted settings don't guarantee identical behavior: an effort level doesn't mean the same amount of thinking on both models, and other changes can still break code written for Claude Opus 5.5. If the startup reaches Claude through a cloud platform, its first step is checking that platform's model ID and setup.